**Requested scopes**, a field in the Tunnel OAuth configuration for an MCP tunnel connector in Claude Enterprise, lists the OAuth scopes that Claude asks for at sign-in. Separate them with spaces, as in `openid docs:read docs:write offline_access`. Check the authorization server's metadata for `offline_access`, and if it's listed there, include it so that members stay connected.